**Which MCP message triggers a tool, and what comes back?**

`CallToolRequest` goes out and `CallToolResult` comes back. In the Model Context Protocol (MCP), the MCP client, your application's access point to a server's tools, sends a `CallToolRequest` to ask the MCP server to run one specific tool with the arguments it supplies. The MCP server returns the results in a `CallToolResult`. For example, a client inside your server can send a `CallToolRequest` to an MCP server for GitHub and receive the outcome as a `CallToolResult`. This pair differs from `ListToolsRequest`/`ListToolsResult`, which is how the client learns which tools a server has.